Inside a crossword-construction app, the developer's code has to check each candidate word against the grid before anything else is asked of the model. She wants to own every turn of that loop. The Messages API fits this job: it offers direct model prompting access and is best for custom agent loops and fine-grained control.

Her second idea has a different shape. She wants to hand off a long job, such as researching clue material for a whole puzzle book, and collect the output later. Anthropic's other way to build with Claude suits that one. Claude Managed Agents, in beta, is a pre-built, configurable agent harness that runs in managed infrastructure, and it is best for long-running tasks and asynchronous work. Its requests carry the beta header `managed-agents-2026-04-01`.